Two kinds of trouble show up in the logs of a subtitle-translation service: sometimes it sends too many requests, and sometimes an answer takes too long. Both are recorded as "call failed", and the operators want to tell them apart from everything else.

The Claude API Rust SDK (beta) distinguishes them in its `CallError` type. A rate limit arrives as `CallError::Api` whose `kind()` is `ApiErrorKind::RateLimit`. A timeout has a variant of its own, `CallError::Timeout`. A last arm passes any other error up to the caller:

```rust
use anthropic::{ApiErrorKind, CallError};

match client.messages().create(params).await {
    Ok(message) => println!("{}", message.text()),
    Err(CallError::Api(error)) if error.kind() == ApiErrorKind::RateLimit => {
        eprintln!("Rate limited: {error}");
    }
    Err(CallError::Timeout(error)) => eprintln!("Timed out: {error}"),
    Err(error) => return Err(error.into()),
}
```

The service needs no retry loop around this block, since the SDK retries failed requests itself.